Launch is tomorrow for a bookshop chain's recommendation agents, and the release engineer has no evidence yet that the server may write to its new secret storage. His fallback plan was to boot everything, save a dummy credential and see what happens.

Self-hosted Claude Managed Agents ships a command for this check. `validate-store` creates a test secret under the prefix set in `secret_store`, reads it, and deletes it, without starting the server. On a host:

```bash
./cma-server validate-store -config /etc/cma-server/config.yaml
```

Success looks like a final line that says `pass` and exit code `0`. The command should run before the server's first start and again after any policy change, from the place where the server runs and with its environment. With Azure Key Vault, it should be run against the key vault before anyone relies on that vault.